**What fields come back from `anthropic_beta_rbac_group`?**

Six, all of them read-only. After the Anthropic Terraform provider's `anthropic_beta_rbac_group` data source looks up an RBAC (role-based access control) Group, it exposes `created_at`, `id`, `name`, `role_ids`, `source_type` and `updated_at`. Five of these are Strings, and `role_ids` is a List of String. Because they are read-only, you can reference them elsewhere in your Terraform configuration but you cannot set them in the data source. The value you do supply is the required `rbac_group_id` argument, which is separate from those six attributes.